**The Review card under Claude's reply**

**Review** can appear on a card under Claude's reply when Claude can't reach a new site that a Claude Science plugin update added. If the card shows up, selecting **Review** is one way to allow the waiting sites. Doing so requires Owner access on Team and Enterprise plans. Once the sites are allowed, wait a minute and then select **Try again**.